A software architect at a logistics firm is uneasy about letting an AI agent write production code directly, and she wants to know whether a large company has tried a different division of labor. Datadog has. Michael Segner described it in the claude.com article "How Datadog built a 'universal machine tool' for Claude Code," dated July 21, 2026.

In Datadog's arrangement, the agent writes specifications, which are precise descriptions of the intent and the problem domain, instead of writing application code. A deterministic kernel called Temper reads each specification, verifies it through four layers of analysis and deploys the running system it describes. The reasoning is that agents can produce code faster than any team can review by hand, and they can make mistakes.